**`ClaudeRunnersBelowFloor` reports 0 runners while all are healthy**

*I pasted in the below-floor alert for our self-hosted Claude Code fleet and it's firing with a value of 0. Every runner is up. What did I miss?*

Check the namespace. This fixed-fleet Prometheus alert for Claude Code self-hosted environments (public beta on Team and Enterprise plans) names `claude-runners` in two places:

```yaml
expr: (count(claude_code_self_hosted_runner_info{namespace="claude-runners"}) or vector(0)) < 2
labels: {severity: critical, namespace: claude-runners}
```

Replace it with your own namespace in both the matcher and `labels`. If runners live in several namespaces, copy the alert once for each additional one. When your scrape targets carry no `namespace` label at all, delete the matcher and the label, because otherwise the alert reads 0 and fires.